Reviewing a pull request for a chess coaching app, a senior engineer stops at a dated header value and asks why the requests need it. The author is building a study partner on Claude Managed Agents that looks up openings on a few chess sites only.

The value is a beta header. On the Claude API, beta headers give a developer access to experimental features and new model capabilities before they become part of the standard API. The one for Managed Agents is:

```text
managed-agents-2026-04-01
```

It belongs in this pull request because the study partner relies on web domain restrictions, the `allowed_domains` or `blocked_domains` lists on the `web_search` and `web_fetch` entries of the agent toolset. That feature is in Beta on Managed Agents, where the header is required. The header is not listed for the Messages API, in which the same feature is Available.